# Design note: server certificates for a multi-host MCP tunnel in Claude Enterprise

This note covers certificate handling when one Claude Enterprise MCP tunnel runs on several Docker Compose hosts.

## Roles

The host that you set up before the others is the first host. Unless you supply your own server certificate, the setup component ran there. Added hosts rely on the server certificate and certificate authority (CA) of the first host.

## Who renews

Responsibility depends on who issues the certificate.

| Issuer | Renewal |
|---|---|
| Setup | Only the first host renews, about every 60 days. You copy each new certificate to the added hosts. |
| You | You renew your server certificate on each host. |

In the setup-issued case, renewal on the first host leaves the copies elsewhere unchanged. An expired copy makes requests fail, so monitoring should alert on the certificate expiry date of every host.

## Distributing a setup-issued certificate

Two events trigger distribution: a renewal and a new CA. Update the added hosts one at a time, with three actions on each:

1. Fetch `data/tls.crt` and `data/tls.key` from the first host.
2. Set mode `0600` and owner `65532` on the two files, and remove any copy left from the transfer.
3. Create both containers again.

The third action is what loads the new certificate. When `mv` or `install` replaces a file, a proxy that is already running doesn't see the replacement, so placing the files in `data/` is not enough. With two added hosts, finish all three actions on one before starting on the other.